Turning on a remote Model Context Protocol (MCP) server's whole tool set, with default settings, takes three extra arguments in a Python SDK call to the Messages API: the server definition, a toolset naming that server, and a beta value.

```python
client = anthropic.Anthropic()

response = client.beta.messages.create(
    model="claude-opus-5-6",
    max_tokens=1000,
    messages=[{"role": "user", "content": "List your tools."}],
    mcp_servers=[{
        "type": "url",
        "url": "https://example-server.modelcontextprotocol.io/sse",
        "name": "example-mcp",
        "authorization_token": "YOUR_TOKEN",
    }],
    tools=[{"type": "mcp_toolset", "mcp_server_name": "example-mcp"}],
    betas=["mcp-client-2025-11-20"],
)
print(response)
```

Those arguments, `mcp_servers`, `tools` and `betas`, put the beta MCP connector to work.